**Decision guide: what to check before shipping a Claude application**

Three questions come up when testing a Claude application, and each calls for a different check. The guidance here reflects the Claude Cookbook guide "Retrieval augmented generation" from July 2, 2024.

**Does the prompt hold up across inputs?** Use the Evaluation tool for prompts. It helps you spot edge cases where a prompt might not work well, rate individual results, and compare results across test cases to confirm that they are consistent. Its purpose is prompt refinement that leads to more robust applications.

**Does a retrieval pipeline reach the right final answer?** Use an end-to-end evaluation with a judge model. Retrieval augmented generation (RAG) supplies Claude with material from a knowledge base, and the end-to-end check compares each generated answer with a reference "Correct Answer". In the recorded run, Claude 3.5 Sonnet judged answers written by Claude 3 Haiku. The judge wrapped its reply in `<content>` tags, placing its reasoning inside `<explanation>` and a `true` or `false` verdict inside `<is_correct>`. Such evaluations can take a while, and a full run may hit rate limits depending on usage tier.

**Is the model the right one?** Start from the application's specific requirements and pick a model that balances speed against output quality for them. When latency weighs most, note that Claude 3 Haiku had the fastest comparative latency as of July 2024. That ranking describes the models of that date, and absolute evaluation scores should be expected to differ on current models.